In a Claude Managed Agents (beta) multiagent session, one configured model never turns up in the coordinator's `list_agents` results and cannot be messaged with `send_to_agent`. Subagents on the roster are shut out from it as well, leaving the primary thread as its sole caller. This is the advisor, which provides mid-turn strategic guidance and stands outside the roster.